**Q: I'm about to let a coding agent edit the GitHub Actions workflows in anthropics/claude-code. Does the repo tell agents anything about security?**

Yes. The repository's `CLAUDE.md` file gives guidance for Claude Code and other coding agents working in anthropics/claude-code, and it covers security hardening for GitHub Actions. It says that workflow jobs that call Claude run with three protections:

1. An egress-firewall runner, which filters the job's outbound network traffic.
2. A network allow list, kept in `.github/egress-firewall.yaml`.
3. Auto permission mode, set with `--permission-mode auto` on steps that run the Claude Code action.

The instruction is to keep all three whenever a workflow is added or edited, so a new job that calls Claude needs them just as the existing ones do.